# Design note: what a self-hosted Claude Code session starts from

**Context.** A self-hosted runner executes Claude Code cloud sessions on hosts that you operate. Self-hosted environments are in public beta on Team and Enterprise plans. This note covers two inputs to each new session: the program that the runner spawns and the host configuration that it seeds.

**The program.** Without further configuration, the runner spawns its own binary for every session. Setting `--exec-path <path>` or `SELF_HOSTED_RUNNER_EXEC_PATH` substitutes a different binary or a wrapper script.

**The configuration.** At startup the runner snapshots the host config directory, and it seeds each session from that snapshot. `--host-config-snapshot <mode>` (`SELF_HOSTED_RUNNER_HOST_CONFIG_SNAPSHOT`) selects where the snapshot lives. The flag requires Claude Code v2.1.271 or later and accepts two modes.

- `disk`, the default, copies the snapshot into a runner-owned directory under `--base-dir`, the directory for checkouts and per-session working directories. Each time a session starts, the runner compares every file in the copy with a digest held in memory. A modified file fails that session, and the runner then refuses sessions until it is restarted.
- `memory` keeps the entire snapshot on the heap with a cap of 64 MiB. When the snapshot exceeds the cap, sessions still start, but without host config, and they show a notice that says so.

**Consequences.** The two modes fail differently: a modified `disk` copy stops work until a restart, while an oversized `memory` snapshot lets sessions run without the host's configuration. Choosing `disk` doesn't remove the 64 MiB cap from consideration, because a runner that can't write the disk snapshot logs the failure and uses `memory` for that run.